A protected file that is absent today is still blocked from writes, and each platform achieves this differently. macOS relies on glob patterns, so new files are covered just like existing ones. Linux has bubblewrap mount over the spot, using a read-only `/dev/null` or an empty read-only directory at the first missing intermediate component, and `cleanupAfterCommand()` later takes those host mount points away. This is how Anthropic Sandbox Runtime (srt) treats mandatory deny paths that do not exist yet.